Sometimes threshold compaction in the Claude Messages API (beta header `compact-2026-01-12`) generates no summary. No history has been replaced in that case, so an application that trims its own message list must keep the original messages. The sign to check for is a `compaction` block, the block that would carry the summary, whose `content` is `null`; the API ignores a block in that state.